Several of a third-grade teacher's students predicted one result and saw another, and they look rattled. Her instinct is to rewrite the activity so that her below-level group avoids the surprise next time. The science reference of the `k12-lesson-differentiation` skill in Claude for Teachers directs Claude to keep it.

Rule R3 states: "The sensemaking conflict is non-negotiable." The conflict it means is the cognitive one between a student's prior conception and what the student observes. Claude is told not to smooth this over for below-level students, and instead to help them name it with this frame:

"I thought ____ but I observed ____. Now I think ____."

The three blanks hold the earlier idea, the observation and the student's current thinking, so the clash between the first two is put into the student's own words.